Token Weather, the Claude Code mod in anthropics/claude-code-playground that forecasts context-window use, started from an idea that left one point open: where the token counts would come from. Claude's pitch said, "I haven't confirmed which event or call gives the token counts, so that needs a check." During the build, the answer turned out to be this call:

```text
$.session.usage()
```

It returns the same figures as the status line, so the mod shows real numbers and not an estimate.